# Worked Example: An MCP Community Moderator Handles Three Reports

Community Moderators in the Model Context Protocol (MCP) project enforce the Code of Conduct. This example follows a fictional moderator, Priya, through three reports under the rules of SEP-2148, the MCP Contributor Ladder (created 2026-01-15, status Final).

Priya's routine work is to monitor community channels such as Discord and GitHub Discussions for adherence to the Code of Conduct. Her role gives her moderation rights on those platforms, access to moderation tools and private moderation channels, and a place in the community moderator roster.

**Report 1: a violation on Discord.** Initial triage and response are Priya's responsibility. For a Code of Conduct violation she may issue a warning, mute the user or ban the user temporarily. She coordinates with the other moderators so that enforcement stays consistent, and she issues a warning. Afterward she documents the action and keeps the details of the incident confidential.

**Report 2: a complex incident in GitHub Discussions.** Triage shows that this case is serious. Moderators escalate serious or complex incidents to Core Maintainers, so Priya passes it up to them.

**Report 3: a dispute that involves Priya.** The third report concerns a thread in which she was personally involved. She must recuse herself. An incident of this kind is handled directly by Core Maintainers.

| Case | Who acts |
| - | - |
| Ordinary incident report | Community Moderator triages and responds |
| Serious or complex incident | Moderator escalates to Core Maintainers |
| Moderator personally involved | Moderator recuses; Core Maintainers handle it directly |